Company filings, earnings transcripts, news and macroeconomic trends are examples of unstructured data that can enrich a credit picture. One Claude marketplace listing says it uses such material to enhance three other inputs: probability of default metrics, the proprietary ratings and research of Moody's Ratings, and information about an entity, including its management, ownership and financials. The product that brings these inputs together is Moody's Credit MCP.